# Troubleshooting: MCP elicitation requests that vanish or get refused in Claude chat

These entries cover a remote Model Context Protocol (MCP) server on specification version 2026-07-28 that uses elicitation (forms and links that ask the person for input during a tool call) in Claude chat conversations.

**The request appeared, then went away, and the server got `cancel` or no second call.**
The time to answer may have run out. Plan for 90 seconds in chat. Past the time limit, Claude withdraws the request. Shorten the form or the task behind the link so that a person can finish within that window.

**Early requests showed up, but later ones in the same tool call were canceled unseen.**
Add up the requests across all rounds of the call. Chat conversations allow for 10 in total, and Claude can cancel further ones without displaying them. Unanswered earlier requests, sent while Claude answered the same message from the person, can also cause an unseen cancellation.

**A request was canceled without appearing, or the tool call failed, and the result was large.**
Measure the whole `input_required` result, `requestState` included. It needs to be under 32 KiB. A small form with bulky state can cross that line.

**The person can decline a link but has no way to continue.**
Claude refused the link. Check the length first, because anything over 8 KiB is refused. Links to claude.ai, claude.com and some other Anthropic sites are refused too, and the address must use `https`.

**Confirming a fix.**
Add the server to Claude as a custom connector and watch a real call. When testing in a Claude mobile app, update the app beforehand, since older versions don't always show a request.